**Two teams here run Claude Fable 5.2 on similar small tickets. One gets tidy refactors, and the other gets new code bolted onto old patterns. What could explain that?**

Compare how each prompt describes who the code belongs to. Claude Fable 5.2 pays close attention to ownership. Anthropic tested this on small coding tasks: when the prompt presented the code base as the model's own, the model often merged duplicated code and sometimes fixed related problems without being asked. When the prompt presented the code as someone else's, or never raised ownership, the model tended to extend the existing structure, even if doing so repeated code already there. The team getting refactors may be telling the model the code is its own, while the other team may say nothing about ownership.